Effort is the setting to use with adaptive thinking on the Claude API; a token budget has no place there. If the `thinking` object still includes `budget_tokens` while adaptive thinking is selected, remove the field and set effort in its place. Leaving it in returns a 400 `invalid_request_error` with this message:

```text
thinking.adaptive.budget_tokens: Extra inputs are not permitted
```